Customers sometimes ask whose rates apply when they link their Claude organization to a developer's app. The answer is shown to them during approval: their own organization pays for the usage, at its own rates. They see this statement and press **Continue** on the screen named **How it works**, one of the screens in the approval page for Linked billing (in beta on the Claude API).